The FINNY connector for Claude can show users the campaigns in their FINNY account. Campaigns appear newest first, and each one comes with its status, its channels and its launch date. Users who are looking for a particular campaign can also search by name. Among the connector's tools is one called `list_campaigns`.